A postdoc with limited scratch storage asks Claude to get a published RNA-Seq study for her. She worries that the whole study will be pulled down when she needs only part of it.

The GEO/SRA reference in the nextflow-development skill, from Anthropic's bio-research plugin, gives Claude two instructions that address this. Claude is told to always fetch study info first, so the user can see what data is available. It is also told to ask for confirmation before downloading, by presenting the sample groups and their sizes and then asking which subset to download using AskUserQuestion. The reference gives this example of the question:

```
Question: "Which sample group would you like to download?"
Options:
  - "RNA-Seq:PAIRED (42 samples, ~87 GB)"
  - "RNA-Seq:SINGLE (7 samples, ~4.5 GB)"
  - "All samples (49 samples, ~92 GB)"
```

From options like these, she can choose the group that suits her question and her disk.